**Two tests that move a tool to `always_ask`**

Go through an agent's tools and ask two things of each. Would a change it makes beyond the sandbox be impossible for you to reverse? Should it take more than relayed end-user text to make it run? A yes to either one means the tool belongs on `always_ask`, whereas `auto` is recommended for most tools. In Claude Managed Agents (beta) you record the result in the tool's `permission_policy`, spelled `permissionPolicy` for Java and PHP or `PermissionPolicy` for C# and Go.